Control of the authorization server is a requirement for offering signing in with Claude, a beta option, on an MCP connector. It means that the developer can change three things: the authorization endpoint, the login page and the permission screen. This holds even when a vendor hosts them. Building and publishing the sign-in also takes items such as a test server and a domain of the developer's own.